**`com.anthropic.models.beta.sessions` and `com.anthropic.models.beta.sessions.resources`**

These two packages of the Anthropic Java SDK hold the classes for GitHub integration in Claude Managed Agents (beta). The shorter package, `com.anthropic.models.beta.sessions`, contains `BetaManagedAgentsGitHubRepositoryResourceParams`, which is used to mount a repository on a session. The longer one, ending in `.resources`, contains `ResourceUpdateParams`, which is used to rotate the mounted repository's authorization token.

```java
import com.anthropic.models.beta.sessions.BetaManagedAgentsGitHubRepositoryResourceParams;
import com.anthropic.models.beta.sessions.resources.ResourceUpdateParams;
```